A four-week reading schedule can move from theory to evidence to open questions. Week 1 goes to Foundation Papers, which supply the theoretical framework; Weeks 2-3 go to Mechanism & Evidence; Week 4 goes to Gap Analysis, which strengthens critical analysis. Claude produced this three-phase plan in Claude Academy's gut-brain axis literature review example, with PubMed connected. The plan covered 42 curated PubMed papers, made up of 18 randomized controlled trials (RCTs), 12 mechanistic studies and 12 systematic reviews.